**Runnable examples in the Anthropic SDK repositories**

Anthropic publishes its Claude API client libraries as GitHub repositories, one per language: Python, TypeScript, Java, Go, Ruby, C#, PHP and Rust. The names follow a pattern, such as `anthropics/anthropic-sdk-python`, `anthropics/anthropic-sdk-go` and `anthropics/anthropic-sdk-csharp`. Besides the library code, each repository contains a directory named `examples/` that holds complete, runnable programs. These programs show how a call is spelled in that particular language.

One group of examples deals with refusal fallback, meaning a fallback for when a request is refused. The group is also labeled `fallbacks`, after the parameter of that name. It covers three subjects:

1. Registering middleware on the client side.
2. Fallback state.
3. The server-side `fallbacks` parameter.

The first and third items are two different approaches. Middleware registration belongs to the client side, and the `fallbacks` parameter belongs to the server side. A developer who reads these examples can therefore compare both approaches in the language of their own project.

Coverage of this group is wide but has one gap. Seven of the eight repositories include the refusal-fallback examples: Python, TypeScript, Java, Go, Ruby, C# and PHP. The Rust repository, `anthropic-sdk-rust`, is the exception. It has an `examples/` directory with runnable programs like the others, but the refusal-fallback / `fallbacks` programs are not among them. A Rust developer who browses that directory will find sample code for other purposes and should not expect to find the fallback examples there.